**`ShoppingAgentConfig`: fields that are prompt bytes**

`ShoppingAgentConfig` in `shopping_agent/config.py` holds the shopping agent's settings in Anthropic's commerce-agents reference code. Seven of its fields are prompt bytes, which means they render into the static system text or the tool list. Three stand on their own and four are system switches:

```
domain_rules
domain_search_notes
enable_disclosures

# system switches
enable_cart
enable_orders
enable_policies
enable_fulfillment
```

Per the commerce-prompt-caching skill, changing any of them is a redeploy and the next request misses the cache.